**I'm new to this. My `user` message has some text, an answer to Claude's wait call, and two late results from async tools. What order do they go in?**

Put all the `tool_result` blocks first and the text after them. That ordering holds for every `user` message on the Claude API, and messages carrying late results (results for calls you earlier answered as running) are no different. Among themselves, the result blocks can be in any order, so the wait answer may come before or after the late results.

```json
{
  "role": "user",
  "content": [
    { "type": "tool_result", "tool_use_id": "toolu_01", "content": "227 passed, 1 failed: test_login" },
    { "type": "tool_result", "tool_use_id": "toolu_02", "content": "A result arrived." }
  ]
}
```

Above, the late result precedes the wait answer. Any text would follow both.